A developer building a purchasing helper for a kitchenware shop wonders whether each new question will repeat lookups that were already made, and considers pasting old results into every prompt by hand.

In a multi-turn tool loop on the Claude API, the `messages` history does this job. Each tool's output goes back as a `tool_result` block in a user message, and it stays in the list for later turns, where Claude can reuse it.

An illustrative inventory exchange, in a program calling `claude-opus-5-6` with a `get_record` lookup tool, shows the effect. The first question, about product MUG-7, fetches supplier SUP-2, with its 4-week lead time and 200-unit minimum order. The follow-up is "How about MUG-9? Can both share one order?" The model fetches only MUG-9 and skips SUP-2, because that record is already in the history. The developer simply keeps sending the same growing list.